Sixty to 90 days of developer time covered exchange connectivity work that, a year earlier, would have taken about two years. That reduction was reported for certain large-scale projects to build and maintain a trading firm's connections to exchanges. The firm is Optiver, and Anthropic's customer case study credits the change to its use of Claude.